Two developers at a ticketing company share one Amazon Bedrock token. One writes a Python job for event descriptions, the other a TypeScript backend for the help widget. Both searched the client options for something named "token" and found only the AWS session token setting.

A Bedrock bearer token, which replaces AWS credentials, goes in the API key slot instead. The Anthropic Python SDK takes it as `api_key`:

```python
from anthropic import AnthropicBedrock

client = AnthropicBedrock(api_key="your-bearer-token", aws_region="us-west-2")
```

The TypeScript package `@anthropic-ai/bedrock-sdk` takes it as `apiKey`:

```typescript
import AnthropicBedrock from "@anthropic-ai/bedrock-sdk";

const client = new AnthropicBedrock({
  apiKey: "your-bearer-token",
  awsRegion: "us-west-2"
});
```

Either client then calls `messages.create` with a model such as `us.anthropic.claude-opus-4-6-v1`. That model, Claude Opus 4.6, doesn't support API version `2026-10-21` on Bedrock, so they install earlier SDK versions: `pip install -U "anthropic[bedrock]<2"` and `npm install @anthropic-ai/bedrock-sdk@0`.